Request size limits can stop a Claude API call short of the 600-image maximum. On the first-party Claude API the limit is 128 MB; other platforms set their own. The Files API helps: an image is uploaded once, and the request refers to it by the returned `file_id`, which keeps the payload small. That is not a complete fix. Many large images can still make the request fail below 600, so their dimensions or file sizes should be reduced, by downsampling for example, before they are uploaded.